"The USD 4,200 invoice from Acme Corp is 23 days overdue. Call Sarah Chen at 415-555-0192 today." This sample shows the level of detail wanted for the single action a Business Pulse report recommends for the day. Amounts, people and deadlines are to be named, and a general suggestion like "review cash flow" does not meet the standard. The example and the rule appear under the "#1 Priority" heading in the output template for the business-pulse skill of Anthropic's Small Business plugin.